Fatima's billing rewrite lives mostly in two repositories, though eight others might need a small edit someday. The design notes sit in a Google Drive folder. She's tempted to attach all ten repositories just in case.

When she creates a Claude Code project (public beta on Pro, Max, Ultra, Team, and Enterprise plans), the optional **Context** field of the **New project** dialog is where these materials go. It accepts the GitHub repositories the project works on, plus files, folders, or Google Drive folders that threads, the project's worker sessions, should read. She clicks **+** for each item.

The better choice is to add the repositories most tasks need rather than every one the work might touch. Fatima adds the two main repositories and the Drive folder, and can add others later in **Project settings > Environment**.